Marta, a freelance illustrator, has taken part of her pay in cryptocurrency for a while. Some coins went through an exchange, some sat in a wallet, and some moved directly on a blockchain. Her accountant has now asked for a tax report, and all she has are scattered records in three places.

Summ is a service aimed at this gap. According to its listing on the Claude marketplace, Summ "turns transaction history from exchanges, wallets, and blockchains into accountant-ready crypto tax reports." Those three kinds of record are the ones Marta holds, so her exchange trades, wallet activity and on-chain transfers are the input. The output, as the listing describes it, is a crypto tax report in a form ready for an accountant like hers.